**Where does the citations flag go in a Python request?**

*I put my text in the prompt and looked for a citations argument on `messages.create`. Wrong place?*

Wrong place. With the Claude Messages API, the flag sits inside a document block in the user message, and your question follows as a text block:

```python
import anthropic

client = anthropic.Anthropic()

response = client.messages.create(
    model="claude-opus-5-6",
    max_tokens=1024,
    messages=[
        {
            "role": "user",
            "content": [
                {
                    "type": "document",
                    "source": {
                        "type": "text",
                        "media_type": "text/plain",
                        "data": "The grass is green. The sky is blue.",
                    },
                    "title": "My Document",
                    "context": "This is a trustworthy document.",
                    "citations": {"enabled": True},
                },
                {"type": "text", "text": "What color is the grass and sky?"},
            ],
        }
    ],
)
print(response)
```

Your text goes in `data`, with `"type": "text"` and `"media_type": "text/plain"` marking it as a plain text document. The optional `title` and `context` fields reach the model but are not cited from.